**I'm adding an allowlist check before enabling async tools. Which model strings go in it?**

Fourteen models support async tools on the Claude Messages API:

```text
claude-opus-4-8    claude-opus-5      claude-opus-5-5    claude-opus-5-6
claude-sonnet-5    claude-sonnet-5-5  claude-sonnet-5-6
claude-haiku-5-5
claude-fable-5     claude-fable-5-1   claude-fable-5-2
claude-mythos-5    claude-mythos-5-1  claude-mythos-5-2
```

Make the check depend on the platform, because not every platform offers the whole set. The Claude API supports async tools on all fourteen. Claude Platform on AWS offers the feature on none of the Claude Mythos models. Amazon Bedrock leaves out Claude Fable 5.2, Claude Mythos 5.2, Claude Opus 5.6, and Claude Sonnet 5.6, while Amazon Bedrock (bedrock-runtime) leaves out only Claude Mythos 5.